**Checking keys, buckets and region status for Claude on Google Cloud's Agent Platform**

An organization that wants to see which encryption keys and storage buckets a Google Cloud project has for Claude on Google Cloud's Agent Platform, and what status each region is in, can get all of it from one read request to the Claude API:

```
GET /v1/organizations/providers/google/projects/{project_number}/data_controls
```

This beta endpoint is called Get Google-Managed Project Data Controls.